Attentive is a plugin listed in the Claude marketplace, where it carries the tagline "Attentive, inside the AI tools you already use." Its core is the Attentive MCP server, which connects a user's Attentive account to Claude and to other AI assistants. The listing offers an "Add to Claude" link and groups the server's key features under campaigns, journeys, segments, email design, copy generation and reporting.